For `client.messages.count_tokens` in Anthropic's Python SDK, an image plus text is expressed as a `content` list with two blocks. The `image` block has a `base64` source holding `media_type` and `data`, where `data` is the base64-encoded image as a UTF-8 string. Anthropic's `image/jpeg` sample returns `{ "input_tokens": 1028 }` on `claude-opus-5-6`.

```python
import base64
import httpx2

image_url = "https://platform.claude.com/docs/images/vision-example.jpg"
image_media_type = "image/jpeg"
image_data = base64.standard_b64encode(httpx2.get(image_url).content).decode("utf-8")

client = anthropic.Anthropic()
response = client.messages.count_tokens(
    model="claude-opus-5-6",
    messages=[
        {
            "role": "user",
            "content": [
                {
                    "type": "image",
                    "source": {
                        "type": "base64",
                        "media_type": image_media_type,
                        "data": image_data,
                    },
                },
                {"type": "text", "text": "Describe this image"},
            ],
        }
    ],
)
print(response.json())
```